`default` is the name of the environment that the Helm charts create for a self-hosted Claude Managed Agents server. The quickstart stack creates one too, under the name `compose-sandbox`. Starting a session calls for the environment's ID, and this command shows each environment's name together with its ID:

```bash
ant beta:environments list
```

If you run workers of your own, use the environment ID that the admin CLI printed when you set them up.